`claudeServerToolActivity(for:)` is a method on `Transcript.Response` entries in the beta Claude for Foundation Models Swift package. Within such an entry, a server tool call is an empty text segment. Given a segment, the method returns a `ClaudeServerToolActivity` if it is a server tool call and `nil` otherwise, which lets you show calls in position.

```swift
for case .response(let entry) in session.transcript {
  for segment in entry.segments {
    if let activity = entry.claudeServerToolActivity(for: segment) {
      if case .webSearch(let search) = activity.content { print("Searched for \(search.query)") }
    } else if case .text(let text) = segment {
      print(text.content)
    }
  }
}
```